**Python SDK: should the warm-up call and the real call to Claude build their system prompts separately?**

Share one definition. Declare the system prompt once, with its `cache_control` breakpoint, and pass that same object and the same model to both calls. Only `max_tokens` and the user message differ:

```python
client = anthropic.Anthropic()

SYSTEM_PROMPT = [
    {
        "type": "text",
        "text": "You are an expert software engineer...",
        "cache_control": {"type": "ephemeral"},
    }
]

# At startup: write the cache, generate nothing
client.messages.create(
    model="claude-opus-5-6",
    max_tokens=0,
    system=SYSTEM_PROMPT,
    messages=[{"role": "user", "content": "warmup"}],
)

# Later: the real request
response = client.messages.create(
    model="claude-opus-5-6",
    max_tokens=1024,
    system=SYSTEM_PROMPT,
    messages=[{"role": "user", "content": "Explain consistent hashing."}],
)
```

The `"warmup"` string is a placeholder that is read but never answered. Keep the breakpoint on the system block and off the placeholder, and use the same thinking configuration and `output_config.effort` in both calls.